**Q: Verify in the Claude Console says "Connection failed" for my encryption key. Would the Admin API give me a different result?**

It would give the same result. For customer-managed encryption keys (CMEK), three entry points share one key check: **Verify** in the Claude Console, **Add** on claude.ai, and the validate call in the Admin API. **Connection failed** is how the Claude Console reports that this shared check did not pass, so switching tools won't get around it. Work through the causes for the service that holds your key, which is AWS KMS, Google Cloud KMS, or Azure Key Vault. Each has its own typical problems, such as a wrong organization ID, label, or tag.